**Why does Claude switch from clickable options to a plain chat question after showing the lesson draft?**

The reason given in Anthropic's k12-lesson-plan-creation skill is that a typed reply can carry the changes themselves, which a picked option cannot do. So once the quick draft is on screen, Claude is told to ask what's next in ordinary chat, inviting the teacher either to describe what should be different or to say go ahead. When change requests arrive, Claude applies them to the draft right in chat and presents the revised version again. The skill notes that changes are quick to make at this stage.